**We're building on the commerce-agents merchant agent for a property business, and the stock cards don't show occupancy. How are we supposed to get a calendar view in there?**

Add it as an extension. A vertical, meaning a domain-specific build on the reference merchant agent in Anthropic's anthropics/commerce-agents repository, brings its own components alongside the four built-in ones in `merchant_agent/enrichment.py`. The repository's examples do this three times, with `present_occupancy_calendar`, `present_plan_mix` and `present_event_pacing`, and the first is the closest match to what you describe. How extensions work is the topic of the commerce-ui-tools skill, which the commerce-merchant-operations skill in the commerce-builder Claude Code plugin points to, so look there and at the example component when you write yours.